Which credential wins when several are available to Terraform? For the Anthropic Terraform provider on the default `platform`, it is the earliest one set in a six-step order. An `api_key`, `auth_token`, or `profile` in the provider block comes first. `ANTHROPIC_API_KEY` is second and `ANTHROPIC_AUTH_TOKEN` is third. Fourth is the `ant` CLI profile that `ANTHROPIC_PROFILE` names, and fifth are the variables for workload identity federation. The `ant` CLI's active profile is used only when none of the other five is set.